Last Tuesday's release at a ticketing software company went out with a broken migration, and the postmortem author wants to see the Claude conversations and sessions around it, along with the files involved. A developer wonders whether the company's prompt-screening setup can be asked to replay them.

Looking back is the Compliance API's role. In a Claude Enterprise organization, it retrieves activity, chats, files, projects, session transcripts, and users for audit and export, acting after the fact. The developer calls Anthropic's API, pulls the relevant chats, files, and session transcripts, and hands them to the reviewer.

The screening setup is Inference hooks, which works at a different moment: Anthropic calls the company's AI security server before inference runs and waits for an allow or deny verdict. It can archive transcripts as they arrive if built to do so, as a push-based alternative to polling.